**Web search without the code-based filtering step**

*Does every version of the Claude API web search tool filter its results with code? For a comparison test I want a version that doesn't.*

Not every version does. The previous version, `web_search_20250305`, is also available, and it comes without dynamic filtering, so it can serve as the unfiltered side of your test.

Dynamic filtering is the feature in which Claude writes and executes code to filter search results before they reach the context window. It is built into `web_search_20260209` and later versions, such as `web_search_20260318`, and activates automatically on Claude 4.6 and later models, including Fable and Mythos. Choosing `web_search_20250305` means going without the accuracy and token efficiency improvements that the filtering provides.